A TRES Finance user may ask for balances as of an earlier date without saying whether the figures must come from a commit snapshot. Unless the user specifically needs that commit-based data, which the Asset Balances - Archives report supplies, Claude is instructed to suggest the reconstructed option. In the tres-report-advisor skill of the TRES Finance plugin for Claude Code, the default answer to such a request is Asset Balances with Time Capsule, API type `HISTORICAL_BALANCE`.